A student building a web app leaves Claude Code, Anthropic's agentic coding tool, working on a feature, and she doesn't want it to quit while the build still fails. She has written her condition as a plain order rather than a question:

```
Carry on if the build is broken
```

That text belongs in a `prompt` hook on the Stop event, or on SubagentStop for subagents. Claude Code 2.1.294 improved how `prompt` hooks on those two events are judged when they are written as instructions, and this sentence is the example its changelog gives. The stated effect is that Claude is less likely to stop early. The changelog says "less likely", so it does not guarantee that early stops never happen. She can keep her instruction-style wording on 2.1.294.